The elapsed-time technique for the Claude API consists of telling Claude that time matters and showing it how much time has passed. It is meant for workloads where wall-clock time matters. In Anthropic's published runs, tasks finished sooner and cost less per task, at a small cost in score. That score loss makes it a tradeoff, to be validated on the workload like any other. The published results give direction only, since per-model figures change with each model release.